**A transcript or file still exists after cleanup**

Suppose an administrator finds an expired session's transcript, a file on a self-hosted runner, or an artifact now owned by a person, all tied to a Slack channel thought to be cleared. Each belongs to a category that may be left behind. Others include some restarted sessions, artifacts older than the channel's current ID, workspace notes Claude saved from the channel, and, for a channel shared across an Enterprise Grid, memory and other data. These are known exceptions to channel removal in the Claude Tag API, a Claude Enterprise-only beta.